**Claude Sonnet 4, Opus 4 and Opus 4.1 deprecation markers in the Python SDK**

Claude Sonnet 4 and Claude Opus 4 were marked as deprecated in version 0.95.0 of the Anthropic Python SDK, released on 2026-04-14. Claude Opus 4.1 was not part of that change. It received its own deprecation marking later, in version 0.106.0, released on 2026-06-05.